**Q: Where should the model name live in a notebook written for the Claude Cookbooks?**

In a constant. The cookbook-audit style guide in the anthropics/claude-cookbooks repository defines the model name as `MODEL` during setup, just before the client is created, and explains the choice in a comment in its good example:

```python
# constant model name is easier to change
MODEL = "claude-haiku-4-5"

client = anthropic.Anthropic()
```

The guide's setup template follows the same pattern with a different value:

```python
MODEL = "claude-sonnet-5-5"
```

The two snippets use different model names, and what they share is the constant. The reason the guide gives is that a constant model name is easier to change.